`client.beta.environments.work.poller()` is the Python SDK's mid-level work poller for Claude Managed Agents self-hosted environments. It yields work items from Anthropic's queue so your code can dispatch them, and its keyword arguments are `environment_id`, `environment_key`, `drain`, `block_ms`, `reclaim_older_than_ms` and `auto_stop`. With an `AsyncAnthropic` client:

```python
async for work in client.beta.environments.work.poller(
    environment_id=environment_id,
    environment_key=environment_key,
    drain=True,
    block_ms=None,
    reclaim_older_than_ms=2000,
    auto_stop=False,
):
    ...  # dispatch this work item
```

The TypeScript counterpart is `new WorkPoller({client, environmentId, environmentKey, autoStop})`, which comes from `@anthropic-ai/sdk/helpers/beta/environments`.